**Updates and removals under per-plugin auto-install**

Per-plugin auto-install from a trusted origin (a `url` marketplace on your inference gateway's or bootstrap server's origin) keeps plugins current in Claude Desktop on 3P. A newly published version is picked up with no configuration change and no app relaunch. The two marks in `marketplace.json` differ on removal. When a user removes an `"auto_install"` plugin, it stays removed. A `"required"` plugin can't be removed or turned off, and it is reinstalled for a user who removed it under an earlier version.